Renée looks after the software for a chain of veterinary clinics. She set up an AI agent for the front-desk staff, but one of its add-ons does not seem to load, and she cannot tell whether the fault lies in the connection or in the agent's settings.

The claude-tag-troubleshoot plugin in the GitHub repository anthropics/claude-tag-plugins addresses this kind of problem. It is for configuring and debugging @Claude agents, and it covers agent scopes, profiles, connections and plugin/skill loading. Both of Renée's suspects, the connection and the loading, fall within those topics.

It is a helper plugin rather than a service plugin. It uses the same `skills/<name>/` layout as the others but carries different content: a slash command plus two documentation-only skills.